**Invite withdrawal and invite expiry: two ways a seat comes back**

Withdrawal and expiry both release the seat that a `pending` invite, one not yet accepted, holds in a Claude Enterprise organization. Withdrawal is an action you take, and the Admin API supports it. Expiry needs only that the invite be left to run out. This matters solely on plans with a finite seat pool, where each outstanding invite occupies a seat. Plans without a seat pool have nothing to release, because their invites consume nothing.